**Moving a webhook-triggered worker to async tools**

A worker that wakes up only on webhooks can leave a tool call unanswered in a Claude Managed Agents session that was created with `async_tools={"type": "enabled"}`. The gap appears when the call waits on the worker while the rest of the session is still making progress: nothing goes idle, so `session.status_idled` may not be delivered. Closing the gap takes a second source of events. The worker can hold the session's event stream open, or it can also list the events of sessions whose status is `running`.